OpenTelemetry API tracing on Claude Platform is eligible for zero data retention (ZDR), although restrictions apply to Covered Models. A span's ZDR eligibility matches that of the feature producing it. The applicable endpoint is `/v1/messages`. Claude Managed Agents isn't eligible for zero data retention, and its spans follow that status.